`search_events` draws its two settings from two different places in this `mcp_toolset`, written for the Claude Messages API's beta MCP (Model Context Protocol) connector:

```json
{
  "type": "mcp_toolset",
  "mcp_server_name": "google-calendar-mcp",
  "default_config": {"defer_loading": true},
  "configs": {"search_events": {"enabled": false}}
}
```

Its `enabled: false` comes from `configs`, the per-tool overrides, and its `defer_loading: true` comes from `default_config`, the set-wide settings. The remaining tools on the server also take `defer_loading: true` from `default_config`, but their `enabled: true` is the system default.